**Presentation tool calls in commerce-agents**

Presentation tool calls are the form that UI takes in anthropics/commerce-agents, the reference repository for a shopping agent and a merchant agent on Claude. The server validates each such call and fills it in, and the result is streamed as `ui` events. The repository's CLAUDE.md lists this among its design rules: "UI is presentation tool calls, validated and filled in on the server, streamed as `ui` events."